**Code review: leftover `Type` fields in a Go service on v2 of the Claude SDK**

The branch under review upgrades the Claude Go SDK to v2 for API version `2026-10-21`, and two v1 patterns remain in it.

```go
anthropic.BetaManagedAgentsTextBlockParam{
	Type: anthropic.BetaManagedAgentsTextBlockTypeText,
	Text: "Hello Claude!",
}

switch event.Type {
case string(anthropic.BetaManagedAgentsAgentMessageEventTypeAgentMessage):
}
```

**Comment on the literal.** `BetaManagedAgentsTextBlockType` and its constant were removed. A required field with only one possible value now has a type from the `shared/constant` package, as `TextBlockParam.Type` did already. Drop the line, because an omitted field marshals as its one value.

**Comment on the switch.** On the response side, match against the plain string.

```go
anthropic.BetaManagedAgentsTextBlockParam{
	Text: "Hello Claude!",
}

switch event.Type {
case "agent.message":
}
```

**Comment on the always-allow policy.** Its struct had `Type` as its only field, so the literal ends up empty. Structs like this have a constructor in v2, here `NewBetaManagedAgentsAlwaysAllowPolicyParam()`. Inside a union, a pointer to the empty struct is equally valid:

```go
OfAlwaysAllow: &anthropic.BetaManagedAgentsAlwaysAllowPolicyParam{}
```

**Comment on the bash tool config.** Please leave `BetaManagedAgentsBashToolConfigParams.Type` as it is. That field is optional, and optional fields keep their enum.

**Scope.** Before merging, search the rest of the service. Almost all affected fields are the `Type` of a struct under `client.Beta`: Agents, Deployments, Deployment Runs, Dreams, Environments, Memory Stores, Sessions, User Profiles, and Vaults.